At a craft supply warehouse, Rashid photographs loose glass marbles and asks Claude for the total. His workaround for doubtful answers is to send the same short question three times and keep the most common number.

A better approach with Claude's vision capabilities in the Claude API is to give Claude a methodology instead of a simple question. The prompt has Claude identify and number each object, then check the result by counting another way. Rashid places this text in a text block next to the image block:

```
Analyze this image of marbles and determine the exact count using this methodology:
1. Begin by identifying each unique marble one at a time. Assign each a number as you identify it.
2. Verify your result by counting with a different method. Start from the bottom-left corner and work row by row, from left to right.
What is the exact, verified number of marbles in this image?
```